**Am I right that the BlackRock Advisor Center plugin for Claude can help me figure out what to measure a portfolio against?**

Yes. The BlackRock Advisor Center plugin, listed in the Claude marketplace, includes a skill named `guided-benchmark-selection` for this. It helps choose or confirm a benchmark subject, meaning the thing a portfolio is compared with. The skill is used when you ask what benchmark fits, when you ask to compare a portfolio to a model or index, or when you ask to set a benchmark. It therefore applies both when you have no benchmark in mind and when you want to confirm one you have already picked.